Claude Code supported testing and code review on Anthropic's Product Design team, according to the July 24, 2025 article "How Anthropic teams use Claude Code". The team had the agentic coding tool write comprehensive tests for new features. They also automated Pull Request comments through GitHub Actions, a setup in which Claude automatically dealt with formatting issues and the refactoring of test cases.